**I made an API key in the Context7 dashboard. Where do I put it so Claude Code uses my plan?**

Export it as an environment variable named `CONTEXT7_API_KEY` before launching Claude Code, for example in your shell's startup file:

```bash
# e.g. in ~/.zshrc or ~/.bashrc
export CONTEXT7_API_KEY="your-api-key"
```

The MCP server configuration of the Context7 plugin, which Upstash maintains, picks up that variable automatically. Claude Code has to be restarted after you set it. Once it is running again, you can verify usage in the Context7 dashboard at context7.com/dashboard. Without the key, the plugin connects anonymously and shares the anonymous rate limits.